**Waiting for input, or out of budget?**

Two different situations produce the same thread event in Claude Managed Agents (beta). In one, an agent's thread is waiting for input. In the other, the session's shared budget was reached and the thread paused. Both arrive on the session stream as `session.thread_status_idle`, and the `stop_reason` field separates them: a budget pause shows `stop_reason: budget_reached`. Check it on every such event, using the same shape that `session.status_idle.stop_reason` has.